`search_meetings` is a Zoom MCP (Model Context Protocol) tool that searches meetings by topic or time range. Its parameters include `q` for the search text, `from` and `to` for dates written like "2026-03-01", and `page_size`. The zoom-mcp skill of the partner-built Zoom plugin, in Anthropic's knowledge-work-plugins repository, says to use it when the user starts from what was discussed rather than from a known meeting ID. The skill's example call is:

```text
search_meetings
  q: "budget review"
  from: "2026-03-01"
  to: "2026-03-06"
  page_size: 10
```